An appliance-repair helper sends PDF service manuals to Claude and refers to an SDK constant for its file-size limit. After the developer installs the `anthropic` Python SDK 1.x, two names the code has always used no longer work. Each one has a direct replacement:

| Name on 0.x | Name on 1.x |
|---|---|
| `BetaBase64PDFBlockParam` | `BetaRequestDocumentBlockParam` |
| `READ_MAX_BYTES` | `DEFAULT_MAX_FILE_BYTES` |

Both are breaking changes, so the edit is required wherever the old names appear, in imports, annotations or ordinary expressions. Neither one asks the project owner for a decision. Once the names are swapped, searching the project for the old spellings should come back empty, `python -m compileall -q <scope>` must pass over the upgraded code, and a configured type checker will flag nearly any call site that was missed.